The baseline run is the first run of a measured latency search, in which many speed changes to a Claude workload are compared on an eval. It carries no candidate change. The current setup runs alone, twice, side by side over the same tasks. Whatever gap appears between those two runs is the noise, measured both in seconds and in quality. Because the noise is known at that point, the search's decision rules can be written with their numbers filled in.